Greyed-out skills in Claude, or no Skills section at all, can point to one setting being off. Team and Enterprise members should ask their organization's owner, since the control sits in the "Policy" tab under Organization settings > Plugins & skills. People on Free, Pro, Max, or Ultra can turn it on themselves under Settings > Capabilities. The feature to look for, which every skill depends on, is code execution.